**Once the clinical-trial-protocol skill has joined the files, it just trusts that the `cat` worked and moves on, correct?**

Not quite. After concatenation, Step 5 of the clinical-trial-protocol skill in Anthropic's anthropics/healthcare repository tells Claude to read `waypoints/protocol_complete.md` and verify four things. The file must be readable. It must contain all 12 section headers, from `# 1. STATEMENT OF COMPLIANCE` through `# 12. REFERENCES`. No content may be missing or truncated. And the markdown formatting must be preserved. Should this verification find problems, the skill shows a warning that the file was created but may be incomplete, lists the issues detected, and asks the user to check by hand that all 12 sections are present.